**Troubleshooting: a Skill ID returns 400 and is absent from the Skills list**

*Symptom.* An integration with the Claude Skills API has stopped sending the `anthropic-beta: skills-2025-10-02` header. A custom Agent Skill (an uploaded folder of instructions, scripts and resources) no longer shows up in list responses, and fetching it fails:

```
GET /v1/skills/skill_01AbCdEfGhIjKlMnOpQrStUv
-> 400 error
```

*Likely cause.* Every version of the Skill was deleted while the integration used the beta, which permitted removing a Skill's only version. The Skill still exists, but it has no current version for the API to return.

*Fix.* Upload a version to the Skill, and it becomes readable and appears in lists again. If nobody needs it, delete it; deletion is still allowed in this state.

*Before running a cleanup.* Confirm each ID first. Without the beta header, `DELETE /v1/skills/{skill_id}` removes the Skill together with all of its versions in a single call, and so does a delete through the SDK's `client.skills` or `client.beta.skills` after migration. The beta returned a 400 error while any version existed, so a script that counted on that refusal to protect Skills in use now needs a check of its own.

*Tracing the version deletions.* If the organization's Compliance API was on at the time, its Activity Feed holds records of Skill and Skill version creation and deletion made from the Claude Console, a CLI sign-in or a Developer API key. If it was off, those operations were never recorded, and turning it on now does not recover them.